`spring_workshop_agenda` is an example MCP resource (data a person attaches to a message) written with version 2 of the MCP Python SDK. It asks a booking system for an agenda and returns the text.

```python
@mcp.resource("agenda://spring-workshop", mime_type="text/markdown")
async def spring_workshop_agenda() -> str:
    """Start and end time of each talk at the spring workshop."""
    response = await api.get("/events/spring-workshop/agenda")
    response.raise_for_status()  # stop if the booking system returns an error
    return response.text
```

The decorator supplies the address and MIME type, and the docstring describes the data. `api.get()` makes the request, `raise_for_status()` halts on an error from the booking system, and `response.text` is the value returned.